Parallel operations, less duplicated code and customization are among the goals for a large Claude Code plugin, and the plugin-structure skill's advanced example in Anthropic's claude-plugins-official repository pairs them with separate MCP servers, shared libraries and environment configs. It adds multi-level directories for organization and layered security hooks with validation for security. Together these are the five scaling considerations given for `enterprise-devops`: performance, organization, maintainability, flexibility and security.